Combined SDK and API tracing on Claude Platform needs both OpenTelemetry setups completed. One is the Anthropic SDK setup in code, and the other is a destination added in the Claude Console or with the Admin API. The Admin permission is required for the combination. Coverage extends to any client, including the OpenAI SDK, on the Claude API, Claude Platform on AWS, and Claude Models on Google Cloud (Anthropic managed).